Planners at an events company work two ways in Claude. Some file separate chats under a shared folder-like project. Others keep one long conversation going while Claude splits off the venue, catering and ticketing tasks. The developer of an internal project directory expects to write two importers.

One importer is enough. The first style is a classic project, which bundles chats. The second is the new projects experience, where a project is a single ongoing conversation in which Claude coordinates related work and starts a thread for each task. The project endpoints of the Claude Compliance API return both kinds in the same list and with the same fields.

Page through List projects with a Compliance Access Key that has `read:compliance_user_data`, and read `is_coordinated` when the style matters: `true` marks the new experience, `false` a classic project. These endpoints are limited to Claude Enterprise organizations.